Rootly is a plugin listed in the Claude marketplace on claude.com. Its listing describes seven areas of work: incident response, alert triage, deploy checks, service health, on-call, communications, and retrospectives. The plugin includes skills for these areas, such as alert-triage and deploy-check, along with slash commands such as /alert and /handoff. It can be added from its marketplace page through the "Add to Claude" link.